**Diagnosing "not found" on a Claude Academy request**

After a 404 from the Admin API call `GET /v1/organizations/academy/enrollments`, ask two questions, since both situations give the same error. First, is the key for a parent organization? If so, switch to a key created in claude.ai in the organization whose Claude Academy enrollments you want. Second, does the organization have HIPAA readiness enabled? In that case nothing fixes the error, because the endpoint isn't available to organizations with HIPAA readiness enabled.